**Four variables in the MCP tunnel `.env`**

`TUNNEL_ID`, `TUNNEL_DOMAIN`, `PROXY_IMAGE` and `TUNNEL_CLIENT_IMAGE` make up the whole `.env` file of a Claude Enterprise MCP tunnel deployed with Docker Compose. The first pair identifies the tunnel, and the second pair pins the proxy and client images by digest.

```bash
TUNNEL_ID=tnl_01...
TUNNEL_DOMAIN=abc123.tunnel.anthropic.com
PROXY_IMAGE=us-docker.pkg.dev/anthropic-public-registry/images/tunnel-gateway@<gateway-digest>
TUNNEL_CLIENT_IMAGE=us-docker.pkg.dev/anthropic-public-registry/images/tunnel-client@<client-digest>
```

Replace the examples and placeholders with your values. A release copied to a private registry needs the copies' addresses in both image variables. When the tunnel already exists and you are installing it again, keep its ID and domain the same.